Claude Code is eligible for zero data retention (ZDR) through two offerings that are separate from each other. With pay-as-you-go API keys from a Commercial organization, coverage comes from that organization's Legacy ZDR arrangement for the Claude API. Through Claude Enterprise, coverage comes from ZDR for Claude Code on Claude Enterprise, once Anthropic has enabled it for the organization.